**Decision guide: what needs restarting when Claude Desktop's Code tab misbehaves**

Several fixes for the Code tab (Claude Code inside the Claude Desktop app) involve a restart, but the thing to restart and the work around it differ.

**The Claude Code CLI works, yet the Code tab gives 403 or authentication errors.** Quit the desktop app completely, then reopen it and sign in again. Merely closing the window doesn't count as quitting.

**Claude can't find `npm`, `node`, or another command-line tool.** First prove that the tool runs in your regular terminal, and check that your shell profile sets up PATH properly. Then restart the desktop app, which reloads environment variables.

**PATH isn't updated after the install on Windows.** Here the thing to reopen is the terminal. Start a new terminal window, since only new terminal sessions receive PATH updates.

**The app says "Git LFS is required by this repository but is not installed."** The restart comes last. Get Git LFS from git-lfs.com, run the command below, and only then restart Claude Desktop.

```bash
git lfs install
```

**MCP server toggles are unresponsive, or servers won't connect, on Windows.** Restarting the app is one check among four. Before it, verify the server's configuration in your settings. After it, confirm in Task Manager that the server process is running, and review the server logs for connection errors.